A round, in the eval hill-climbing workflow behind `/claude-api hillclimb`, is the unit of work for improving a Claude-powered app. It begins with a run of the fixed eval. The failures from that run are then read, something in the app's codebase is changed, and the eval is run again. Another round follows unless one of two things has happened: the score has stopped moving, or the budget has run out.